Two-hour identity tokens seemed convenient to the operations team at a bike-share company, so that is what their Idira setup hands out. Now the service that drafts station-rebalancing notes with Claude cannot get access, although its token is fresh.

The lifetime is a problem by itself. With Workload Identity Federation, a workload swaps the JWT-SVID issued by Idira Secure Workload Access (SWA), a JSON Web Token holding its SPIFFE ID, for an Anthropic access token. Anthropic's default is to reject any JWT-SVID that lasts more than 3600 seconds, and a two-hour token lasts 7200.

The fix is on the SWA side: set the trust domain's `jwt.token_ttl` to `3600` seconds or less. A value of exactly `3600` is within the limit, and so is anything shorter.